Eleven problems turned up when the maker of a wedding-seating planner on Claude Opus 5.5 checked why earlier reasoning kept going missing. She intended to run an experiment on each one.

Most need no experiment. With preserved thinking, each `thinking` block's `signature` records the system prompt, tools and messages before it, and rewriting those invalidates the block. Causes sort into five tiers and two cost classes. Tier 0 (fine), Tier 1 (accidental) and Tier 2 (fixable) are one-time matters: nothing to do, remove the edit, or apply the append-only form once, after which the harness stops breaking. Tier 3 (recurring, such as rolling truncation) and Tier 4 (stop, such as pruning old tool results to save cost) charge again on every conversation that reaches them. Her measurement effort belongs on those two tiers, before she decides what to do about them.